# Design note: which `Resource` fields our MCP server fills in

Our server exposes project files over the Model Context Protocol (MCP), version 2026-07-28. Each file is described by a `Resource`, the type for a known resource that the server is capable of reading. The schema demands only `name` and `uri`. This note records our choices among the optional fields, which are `icons`, `title`, `description`, `mimeType`, `annotations`, `size` and `_meta`.

**`description`: always set.** It states what the resource represents, and clients can use it so that the LLM better understands what is available. We write it as a hint to the model, for example "Primary application entry point".

**`size`: set when known.** The number is the raw content's length in bytes. For binary files we measure before base64 encoding, and we never report tokens. Hosts can use the value to display file sizes and to estimate how much of the context window a file would take.

**`mimeType`: set when known.** Markdown files get `text/markdown` and Rust files get `text/x-rust`. If we cannot tell the type, we omit the field.

**`annotations`: set selectively.** This is an `Annotations` object for the client, which can use it to decide how an item is used or displayed.

**`icons`: PNG.** The array holds sized icons for a client's user interface. Every client that supports rendering icons MUST handle `image/png` and `image/jpeg` (and `image/jpg`), whereas `image/svg+xml` and `image/webp` are formats it SHOULD support. SVG scales well but requires security precautions. PNG therefore works in any client that meets the mandatory level.

```json
"icons": [{"src": "https://example.com/rust-file-icon.png",
           "mimeType": "image/png", "sizes": ["48x48"]}]
```